One generated JSON file in a localization engineer's repository keeps ending up unformatted. Everything Claude edits directly in Claude Code is tidy, but this file gets rewritten by a script that Claude runs in the shell.

The cause is the scope of his formatting hook, a shell command that Claude Code runs after a tool call:

```json
{
  "hooks": {
    "PostToolUse": [
      {
        "matcher": "Edit|Write",
        "hooks": [{ "type": "command", "command": "f=$(jq -r '.tool_input.file_path') && npx prettier --write --ignore-unknown \"$f\"" }]
      }
    ]
  }
}
```

A `PostToolUse` hook with the `Edit|Write` matcher runs only after the file-editing tools, so a rewrite made by a `Bash` command doesn't trigger it. To reformat a specific file however it changes, including through `Bash`, he should use a `FileChanged` hook instead. The `PostToolUse` hook still suits the files that Claude changes with `Edit` and `Write`.